**My nightly job runs at 00:15 UTC with a tenant usage key and gets a 400 when it asks for yesterday. What's wrong?**

The job runs too early. With a Claude for Government tenant usage key (beta), which reads usage and estimated cost across organizations through the Analytics API, yesterday becomes readable at 01:00 UTC today. Before then, any range that covers yesterday returns a 400 error, so schedule the job after 01:00 UTC.

These keys also work in whole days only. Set `starting_at` to midnight UTC, and do the same for `ending_at` if you send it. Either omit `time_bucket_width` or set it to `1d`. If your range includes today (in UTC), today is left out of the results.